A verbose compile step in a drone-firmware helper spews thousands of lines, and the very next call to Claude fails. The developer had passed the whole log along, expecting the service to clip whatever didn't fit.

The Claude API doesn't truncate tool results, and it rejects an oversized request. With the Claude bash tool, where the application runs each command and returns the output in a `tool_result` block, trimming is the application's job and must happen before the output is sent. A small Python function handles it:

```python
def truncate_output(output, max_lines=100):
    lines = output.split("\n")
    if len(lines) > max_lines:
        truncated = "\n".join(lines[:max_lines])
        return f"{truncated}\n\n... Output truncated ({len(lines)} total lines) ..."
    return output
```

The firmware helper passes every command's output through this function. The first 100 lines survive, and the closing marker tells Claude that the log was cut and how many lines it had.